`.claude`, `.claude/worktrees` and the worktree directory itself must not be symlinks when Claude Code creates a worktree, a separate git working directory for a session. If any of the three is a symlink, Claude Code refuses and its error names the symlinked path. Remove the symlink, then retry. Versions before v2.1.212 behaved differently: they followed a symlink already committed at one of those paths and could create files outside the repository.